**Retrying Deny Connector Request on a `denied` request**

Deny Connector Request (`POST /v1/organizations/connector_requests/{directory_connector_id}/deny` in the Claude API) is accepted as a retry while the Connector Request, the members' gathered requests for one directory connector, is already `denied`. On such a retry, the call sets a Connector Request Block if the body parameter `block` is `true` and no block is set yet. A block keeps members from asking for the connector. The endpoint is in the beta Connectors API (header `anthropic-beta: ce-connectors-2026-09-16`), for Claude Enterprise organizations only, excluding Claude Platform (Claude Console) organizations and those with HIPAA readiness enabled.